**Test plan: expected responses from Claude Enterprise member write endpoints**

A team wrapping the Admin API for its Claude Enterprise organization can check its response handling against these cases. All assume an Enterprise Admin API key with the `write:members` scope.

**Sign-out (beta).** The wrapper calls this endpoint over HTTP, the route to take when the installed SDK or `ant` CLI version doesn't include it.

1. Send `POST /v1/organizations/users/{user_id}/sign_out` with no body and the header `anthropic-beta: admin-user-sign-out-2026-10-08`, using an `id` from `GET /v1/organizations/users`. Expect 200 and the member's `type`, `id`, `email`, `name`, `role` and `added_at` exactly as before.
2. Repeat without the beta header. Expect 400, with the missing value named in the message.

**Role update**, through `POST /v1/organizations/users/{user_id}`.

3. Request `owner`, `membership_admin` or `primary_owner`. Expect 400, since only `user` and `managed` can be set.
4. Target someone who already holds one of those administrative roles. Expect 400; such changes belong in claude.ai organization settings.
5. Update a role where the identity provider manages roles (advanced SSO or advanced SCIM provisioning). Expect 400.

**Removal**, through `DELETE /v1/organizations/users/{user_id}`.

6. Remove a `user`. Any purchased seat returns to the organization's pool, and the body is:

```json
{
  "type": "user_deleted",
  "id": "user_01AbCdEfGhIjKlMnOpQrSt"
}
```

7. Target a member with an administrative role. The endpoint can't remove them.
8. Remove someone where the identity provider manages membership (SCIM). Expect 400, and have the wrapper tell the operator that only the identity provider can remove this member.